Raj, a sales operations analyst, has an unusual question about event data in Salesforce that none of the ready-made reports answer. He is also unsure how the object he needs is laid out.

Blackthorn Forge MCP, the MCP server that lets Claude operate Blackthorn Events, includes what Blackthorn calls an "escape hatch" for anything its other tools do not cover. It has two parts: an object-describe tool and a SOQL query tool, SOQL being the query language used with Salesforce. Raj can have Claude describe the object and then query it.

The query tool has two stated restrictions. It is SELECT-only, so it retrieves data and does not change it. It is also LIMIT-enforced, so a query's results are capped. Among the tools named in the Claude marketplace listing for the product is `salesforce_soql_query`.